A text-only server in the back room of a bakery chain is supposed to turn daily sales figures into a short written recap. On his laptop, the developer signed in through a web page, but this machine has no browser to open one.

The browser step belongs to `ant auth login`, which runs an OAuth flow against the Claude Console. It is only one way to authenticate `ant`, the Claude API's command-line tool. For hosts without a browser, or for anyone who prefers a different method, the CLI's authentication options include:

- an API key
- Workload Identity Federation
- Google Cloud credentials, for Claude Models on Google Cloud (Anthropic managed)

The developer chooses the option that matches how the bakery accesses Claude. Once `ant` is authenticated that way, the recap job can call the Messages API with `ant messages create`.